An agent that Yusuf built for his startup picks tools in ways he can't quite follow, and he has been asking it in chat to recite its instructions. There is a direct way to read them.

LlamaIndex's ReAct agent exposes its prompts, as the Claude Cookbook's ReAct agent tutorial from March 2024 demonstrates in Python. With `agent` created by `ReActAgent.from_tools`:

```python
prompt_dict = agent.get_prompts()
for k, v in prompt_dict.items():
    print(f"Prompt: {k}\n\nValue: {v.template}")
```

`get_prompts()` returns a dictionary, and each value's `.template` holds the prompt text the agent uses to select tools. The system prompt appears under the key `agent_worker:system_prompt`. Yusuf will find two placeholders in it: `{tool_desc}`, under the list of available tools, and `{tool_names}`, in the line describing the Action format.